Output from an async tool on the Claude Messages API, meaning a tool whose work runs in the background, should say which piece of work it belongs to. Developers writing their own tools should repeat that identifier in normal output and in error text alike. For a test runner, the identifier can be the package, so a result for the api package would open with `api`. Anthropic's async tool loop tutorial demonstrates this with a slow tool whose output always starts with the package's name: `run_tests`.